`attributionProject` is the Claude Code setting that attributes usage to a Claude project for project tags (beta, Enterprise plans), since Claude Code has no project picker.

```json
{ "attributionProject": "PROJECT_ID" }
```

The ID is what follows `/project/` in the project's URL, up to any question mark. In a repository's `.claude/settings.json`, the setting takes effect after the user trusts the folder when Claude Code asks. In `~/.claude/settings.json`, it applies across repositories. With no project set, usage goes untagged without warning. The file must stay valid JSON, as a stray comma can break Claude Code on that computer.